While building a small internal HTTP wrapper for a publishing house, Mei has the AWS request signing working. Now she is filling in the wrapper's configuration and wonders which Anthropic-specific values to attach when it asks Bedrock for the company's agents.

The List Agents endpoint of Claude Managed Agents on Amazon Bedrock (`GET /anthropic/v1/agents`, in beta) accepts two such headers, and both are optional. `anthropic-version` is a single string. `anthropic-beta` is an array of beta values, so her wrapper's configuration should model it as a list, not as one fixed string. Anthropic's example request for this endpoint sends both, with these values:

```
anthropic-version: 2026-10-21
anthropic-beta: managed-agents-2026-04-01
```

Mei can store `2026-10-21` as the version and a one-item list containing `managed-agents-2026-04-01` as the betas. The two dates differ, so she should take care not to copy one into the other's place.